**Getting Claude for Desktop to exit, not just close**

To make new MCP (Model Context Protocol) server settings load, the Claude for Desktop application has to exit entirely. Mac users can choose "Quit Claude" in the menu bar or use the Cmd+Q shortcut. On a Windows PC, find the Claude icon in the system tray (check the "hidden icons" menu if it is not visible), right-click it, and pick "Exit" or "Quit". Linux offers a "Quit" item when you right-click the tray icon, and also a terminal route:

```bash
pkill -f claude-desktop
```